**`sessions.retrieve()` returns `idle`. `sessions.delete()` returns 400. How can both be true?**

Check whether a workflow run is open on the session. In Claude Managed Agents, an archive or a delete might return a 400 while a run is open, even though the session's status reads `idle`.

Polling the status fixes a different problem: the brief lag between the `session.status_idle` stream event and the status you can query. It tells you nothing about open runs, so an `idle` result doesn't guarantee that cleanup will succeed. Ask the agent to stop its runs, or wait until each one has ended, and try the delete then. Switching to `sessions.archive()` isn't a workaround, since it can fail the same way, and an archive that succeeds ends the run.